"Bound to a different conversation" is the wording of a 400 error that can appear when you start a new Claude API message thread (beta) with changed `system` or `tools` on a model with preserved thinking. The change invalidates the `thinking` and `redacted_thinking` blocks already in the conversation. Remove them from the create request, and from any later replay, meaning a resend of the full conversation after the thread can't be continued. The model then responds without that earlier reasoning.